A data engineer, Yuki, loads consumption figures from each of her company's vendors into a warehouse every night. Her loader is written in Rust, and the Anthropic organization is the one feed that someone still pastes in by hand.

The Anthropic Rust SDK supplies that feed through the usage list under organization analytics, which is part of the beta namespace:

```rust
// params: UsageListParams
client.beta().organization().analytics().usage().list(params)
```

The request is `GET /v1/organizations/analytics/usage`, and awaiting the call returns `Page<BetaAnalyticsUsageItem>`, a page of usage items that her loader can process. `list` is the single method on `usage()`. A similarly named neighbor, `usage_report()`, is a different resource: its `list(UsageReportListParams)` sends `GET /v1/organizations/analytics/usage_report` and returns `Page<BetaAnalyticsUsageReportTimeBucket>`.